Jest runs under Anthropic Sandbox Runtime (the `srt` command) with its `--no-watchman` flag, which the README recommends to avoid sandbox violations. Watchman accesses files outside the sandbox boundaries, and those accesses trigger permission errors. With Watchman disabled, Jest falls back on its built-in file watcher.

```bash
srt "jest --no-watchman"
```